When Claude Code refuses to start for a Claude for Government member and asks for an update, the installed release is older than the floor an administrator set in **Minimum Claude Code version**. The command-line tool can also refuse to start for being too new, which comes from **Maximum Claude Code version**, a limit that covers the command-line tool only. Neither bound exists until someone sets it on the **Config** page, where agencies with Claude Code early access see both.